The chief operating officer of a private equity firm is unmoved by demos that generate a fresh valuation spreadsheet. Her firm has its own templates and databases, and its slow spots are peculiar to how it works.

Crunched, an AI Excel analyst built on Claude, addresses this with what Anthropic's case study calls a forward-deployed model, meaning that the product is tailored to each firm's specific modeling and data integration needs. Co-founder Michael Sakowski explained the reasoning, referring to DCF (discounted cash flow) models: "Professionals aren't asking AI to create another DCF template—they already have those. They need help solving firm-specific pain points one at a time to drive productivity." In his view, Excel productivity is not only about building models from scratch.